**Q: Hi! I'm new to Zoom Phone and want to pull our account's text messages through the API. I can't find a "list messages" call. Where should I be looking?**

Look at sessions, because the Zoom Phone API reads SMS at account level through them. The reference in the partner-built Zoom plugin of anthropics/knowledge-work-plugins lists four such `GET` operations, shown here with their operation IDs:

```
GET /phone/sms/sessions                                    accountSmsSession
GET /phone/sms/sessions/{sessionId}                        smsSessionDetails
GET /phone/sms/sessions/{sessionId}/messages/{messageId}   smsByMessageId
GET /phone/sms/sessions/{sessionId}/sync                   smsSessionSync
```

The first gets the account's SMS sessions, and the second gets the details of one session. The third gets a single SMS by message ID, and its path also requires the session ID. The fourth syncs SMS by session ID.